**Picking the right window for a conversation**

A computer science student launches `claude` from her IDE and watches the result land in an output pane. She wants a back-and-forth session with Claude Code, but sees only `Error: Input must be provided either through stdin or as a prompt argument when using --print`.

Some IDE output panes aren't real terminals. Claude Code's interactive UI starts only when stdout is a terminal, and otherwise `claude` falls into non-interactive mode, which needs a prompt. For interactive use, the place where she starts it has to change:

* In an IDE, use the integrated terminal rather than an output pane.
* On Windows, use Windows Terminal or the PowerShell console rather than PowerShell ISE.

She opens the IDE's integrated terminal and types `claude` there, with no flag and no redirection of its output.